Esan Durrani, CEO and co-founder of StudyFetch, described the problem his company addresses in Anthropic's case study. College students, he said, start exploring internships and jobs alongside their studies, unlike in middle and high school, when "your entire life is school." They also lack help when they need it: "When it's 3:00 in the morning your professor isn't going to respond." Durrani said StudyFetch is "not just building a generator that solves one problem in three seconds" but a platform where students spend hours actually learning.